**Adaptive thinking plus tools in one Messages API call (Python)**

*Do thinking and tools need separate requests?*

No. In the Claude Messages API, `thinking` and `tools` go in the same request. This Python SDK example turns on adaptive thinking for `claude-opus-5-6` and offers it one lookup tool:

```python
client = anthropic.Anthropic()

get_record = {
    "name": "get_record",
    "description": "Get a product or supplier record by ID.",
    "input_schema": {
        "type": "object",
        "properties": {"id": {"type": "string"}},
        "required": ["id"],
    },
}
SYSTEM = (
    "After each tool result, reflect on what it shows and "
    "plan your next step before you act."
)
messages = [
    {"role": "user", "content": "Will product MUG-7 sell out before a reorder lands?"}
]

response = client.messages.create(
    model="claude-opus-5-6",
    max_tokens=16000,
    thinking={"type": "adaptive", "display": "summarized"},
    system=SYSTEM,
    tools=[get_record],
    messages=messages,
)
```

The `type` value `"adaptive"` selects adaptive thinking, and `"display": "summarized"` gives the thinking blocks text that you can print. The response can then hold thinking, text and tool calls together.